**Q: I'm new to plugins and don't want to install anything yet. Can I just test one of the claude-code-playground mods once?**

Yes. You can load a mod, which is a Claude Code plugin with a hooks module, for a single session. Clone the anthropics/claude-code-playground repository, move into its mods folder, and start Claude Code with the `--plugin-dir` flag pointing at the mod's folder:

```bash
git clone https://github.com/anthropics/claude-code-playground.git
cd claude-code-playground/claude-code/mods
claude --plugin-dir ./token-weather
```

This example starts a session with `token-weather`, which draws a live forecast of the context window above the prompt. The other two mod folders in that directory are `blast-radius` and `replay-theater`. All three mods require Claude Code 2.1.287 or later.